**Removing every built-in session tool takes three rules**

An operator of a Claude Code self-hosted environment (Team and Enterprise plans, public beta) who wants Claude to have no tools for scheduling tasks, steering other cloud sessions, attaching repositories or following pull requests needs three entries in settings. A single entry falls short: matching is exact and case-sensitive, and the server's registered name depends on how each session was created.

```json
{"permissions":{"deny":["mcp__Claude_Code_Remote","mcp__claude-code-remote","mcp__bf7c680d-5fdc-5ef4-b4a0-abadb619bf0a"]}}
```

Because each entry names the whole server, future tools are denied as well. All three names refer to Anthropic's Claude Code Remote MCP server.